Proof that file blocking works in Inference hooks (Claude Enterprise, file checks in beta) has two parts: a refused upload in a claude.ai chat and a matching deny in the AI security server's records. Use a single file that your rules deny, and not plain text or code, which might skip the file check. Run this test about a minute after enforcement begins. Enforcement begins, once the trial records look right, when the server starts returning real verdicts or, after a shadow trial, when **Mode** is restored to its earlier value.